**KMS key ARN** is the field in the Claude Console that receives the ARN of an AWS KMS key being added for customer-managed encryption keys (CMEK) on Claude Platform. It appears after a first round of input: click **Add key** under **Encryption keys**, type a **Display name**, select **AWS KMS**, and click **Continue**. Paste the ARN into the field and click **Add** to finish adding the key. Verifying the key and attaching it to a workspace are later steps.